**`tool_name` appears on both tool block types in Inference hooks**

`tool_name` is present on `tool_use` blocks and on `tool_result` blocks in Inference hooks frames (Claude Enterprise only). Having it on the result lets an AI security server condition on tool identity without cross-referencing the earlier call. The `tool_use` block carries more: `input` holds the arguments the model passed, and `tool_info` says who runs or provides the tool. `tool_info` is included only on a tool call frame; on other frames it is left out and is never `null`.